**Three tool calls in my Claude Managed Agents session are waiting for approval at once. Does a single confirmation cover all of them?**

It doesn't. Send one `user.tool_confirmation` for every tool-use event that has `evaluated_permission === 'ask'`, the marker for a call that needs your decision. Each confirmation names the call it answers through `tool_use_id`, set to that event's `event.id`, and carries its own `result` of `'allow'` or `'deny'`. Three pending calls therefore need three confirmations, and you can allow some while denying others. A stream loop that responds to each `agent.tool_use`, `agent.mcp_tool_use` or `agent.custom_tool_use` event marked `ask` as it arrives gives you this one-to-one pairing.